A technical writer named Lena keeps her drafts in one folder and wants her Claude Code plugin to offer tools for working with files there. She is looking for a configuration to start from.

The mcp-integration skill in the plugin-dev toolkit has one. Its example of a stdio server, meaning a local Model Context Protocol (MCP) server that Claude Code runs as a child process, sets up a filesystem server:

```json
{
  "filesystem": {
    "command": "npx",
    "args": ["-y", "@modelcontextprotocol/server-filesystem", "/allowed/path"],
    "env": {
      "LOG_LEVEL": "debug"
    }
  }
}
```

The `command` is `npx`, and the `args` array passes `-y`, the package name `@modelcontextprotocol/server-filesystem` and a path. The `env` block sets `LOG_LEVEL` to `debug`. Since `/allowed/path` is a placeholder, Lena replaces it with the path of her drafts folder.